Sales Pipeline for GoHighLevel is a MakeBox plugin listed in the Claude plugin marketplace on claude.com. Its listing describes four main jobs with the deals stored in GoHighLevel: showing them on a board, finding the ones that are stuck, giving the next step for each deal, and moving, updating or closing deals. Those changes happen only after the user approves the exact change.